**The $0 USD spend cap in Linked billing**

A $0 USD spend cap is the smallest that Linked billing (Claude Platform, beta) allows. It refuses every request that the app bills to the customer and produces no cap emails. Any other cap brings two emails from Anthropic to the customer's Admin and Billing members, one at 80 percent and one at the cap. The Claude Console takes caps in whole dollars and has no practical maximum once the app is live.